**Attributes of each entry in `items`**

Every element of `items` in the `anthropic_beta_external_storages` data source of the Anthropic Terraform provider has eight read-only attributes: `id`, `display_name`, `created_at`, `updated_at`, `provider_config`, `setup_template_version`, `status` and `user_profile_id`. The `display_name` is a human-friendly name and is null if none was set. The `user_profile_id` names the user profile that the External Storage is bound to, or is null. `provider_config` and `status` are nested attributes, and the other six are strings.